**Coordinator agent (Claude Managed Agents, beta)**

The coordinator is the agent in a Claude Managed Agents multiagent session that hands work to other agents, called subagents. All of the delegation happens inside one session. The coordinator and every subagent it calls operate in the same container and see the same filesystem, so a file that one agent writes is present for the others. Files are shared but conversations are not: each agent keeps its own history in a separate thread, which is a context-isolated event stream.